**Q: Side research in Claude Code buries my chat in file dumps I never reread. Fix?**

Route that side task through a subagent. A Claude Code subagent runs its own loop in an isolated execution context and returns summarized results to your conversation. A research task can read many files inside the subagent and bring back only the key findings. The trigger for using one is what you describe: a side task floods the conversation with output you won't reference again. Besides context isolation, subagents also suit parallel tasks and specialized workers.